To mark who sent what, a startup incubator that resells Claude API access to its member companies has been prepending each company's name to the prompt text. That doesn't attribute anything: requests with no user profile aren't attributed to any customer.

A user profile registers an end customer once, so a safety enforcement action can apply to that customer instead of the whole organization. With the Python SDK:

```python
profile = client.user_profiles.create(
    name="Example Corp",
    access_type="passthrough",
    external_user_details={"reference_id": "cust-123"},
)
message = client.messages.create(
    model="claude-opus-5-6",
    max_tokens=16000,
    messages=[{"role": "user", "content": "Hello"}],
    user_profile_id=profile.id,
)
```

`"passthrough"` fits because members buy API access. The first call runs once per company and isn't idempotent, so `profile.id` gets saved and passed as `user_profile_id` on every Messages request for that member. On the Claude API, profile creation takes a Developer API key or a `workspace:developer` token (developer role or higher), not an Admin API key.